**Example use cases of the document-critique template**

The document-critique template in Anthropic's playground plugin lists five example use cases:

- SKILL.md review: skill definition quality, completeness, clarity
- README critique: documentation quality, missing sections, unclear explanations
- Spec review: requirements clarity, missing edge cases, ambiguity
- Proposal feedback: structure, argumentation, missing context
- Code comment review: docstring quality, inline comment usefulness

The template is for playgrounds that give structured feedback on text through an approve/reject/comment workflow.